**Caching works with one Claude model but not after I switched. Why?**

*Same short prompt, same `cache_control`, different model and platform.*

Check the length first. Claude prompt caching needs a minimum number of tokens in the cached prefix, and that minimum depends on both the model and the platform, so a prompt that qualified in one setup may be too short in another.

If the length is fine, continue with these items:

- The cached sections must be identical from call to call.
- With explicit breakpoints, meaning `cache_control` placed on individual content blocks, the markers must stay in the same locations.
- Each call must arrive within the cache lifetime, which is 5 minutes by default.

Cache diagnostics, where the API compares consecutive requests and reports which part diverged, covers many of these checks for you.